# Multilingual Support in Claude: Where It Is Available

Multilingual support means that Claude can read input and write output in languages other than English. It is a stable capability of every Claude model, so working in Spanish, Japanese or Swahili does not require a special model. It is also always on in the two APIs that offer it: the Messages API, which takes a list of conversation messages and returns Claude's reply, and Claude Managed Agents. A developer has nothing to enable in either one.

Platforms differ only in which APIs are listed for multilingual support, and they fall into two groups.

| Platform | Messages API | Managed Agents |
| --- | --- | --- |
| Claude API | All models | All models |
| Claude Platform on AWS | All models | All models |
| Claude Models on Google Cloud (Anthropic managed) | All models | All models |
| Amazon Bedrock | All models | Not listed |
| Amazon Bedrock (bedrock-runtime) | All models | Not listed |
| Claude Models on Google Cloud (Google managed) | All models | Not listed |
| Microsoft Foundry | All models | Not listed |

Two pairs of names are easy to confuse. Claude Platform on AWS belongs to the group with both APIs, while the two Amazon Bedrock entries list the Messages API alone. Google Cloud is split the same way: the Anthropic managed offering covers the Messages API and Managed Agents, and the Google managed offering lists just the Messages API.

Across all seven platforms, the Messages API provides multilingual support with any model. Managed Agents adds a second route on three of them.